**We already have our own summarizer, and sometimes we just chop off the oldest messages. That should be harmless to the turns we keep, right?**

Not on Claude models with preserved thinking, such as Claude Sonnet 5.6, where a thinking block depends on the content that came before it. When your code writes the summary, or cuts older turns with no summary at all, the thinking in the turns you kept becomes invalid. You then have two options with the Claude API: strip the thinking from those kept turns, or send `"drop_block"`.

Every further cut invalidates the kept turns' thinking once more, so trim seldom and remove a lot each time. If your real goal is to clear out old tool results, use context editing instead.